Prompt rounds are the iterations of prompt editing in an eval-driven cost-reduction search for a Claude-powered app, where the goal is lower cost at equal or better quality. Each round produces a prompt variant and measures it on the app's own eval. The wins from this lever come in rounds 1-2. Rounds after that are unlikely to add savings, so a team planning the search should expect its gains from prompt edits at the start.